**Documenting outbound traffic from `cma-server` to the Claude API. My draft says "conversation content only." Accurate?**

That draft is incomplete. When a self-hosted Claude Managed Agents server makes a model call to the Claude API, the request includes three IDs as well: the ID of the session the call belongs to, the ID of that session's agent, and the ID of that session's environment. These travel alongside the conversation so far, which itself contains tool inputs and tool results. A more accurate line for your document would be: "Each model call to the Claude API sends the conversation to date, including tool inputs and results, plus the session, agent, and environment IDs." The Claude API is the default inference provider for the server.